**Sandboxed execution for Claude Code agent jobs**

Sandboxed execution is how Claude Code agent jobs run safely in a CI/CD pipeline, including long-running ones. Each job runs in a container governed by a network policy. Its credentials are short-lived tokens scoped to the task, and by default it holds no production credentials at all. The AI-native SDLC playbook lists a sandbox profile of this kind as required infrastructure.